**Can I drop the three `-addext` flags when making the CA for my MCP tunnel? `openssl req -x509` usually gives me a CA anyway.**

Keep them. In the manual Docker Compose install of MCP tunnels on Claude Platform (research preview), the extensions are stated explicitly so the self-signed CA satisfies the tunnel's certificate requirements whatever defaults your distro's `openssl.cnf` contains. The full command creates an RSA 2048 key and a CA certificate valid for 3650 days:

```bash
openssl req -x509 -newkey rsa:2048 -nodes \
  -keyout data/ca.key -out data/ca.crt \
  -days 3650 -subj "/CN=mcp-tunnel-ca" \
  -addext "basicConstraints=critical,CA:TRUE" \
  -addext "keyUsage=critical,keyCertSign,cRLSign" \
  -addext "subjectKeyIdentifier=hash"
```

It needs `openssl` 1.1.1 or later. Afterward, `data/ca.key` and `data/ca.crt` sign the server certificate, and `data/ca.crt` is the file you register in the Claude Console.